To find out which webhook deliveries from Jira Cloud failed recently, you can ask the REST API for that list directly. The jira-api skill, from the jira plugin in Anthropic's `claude-tag-plugins` repository, gives a read-only `GET` request for the purpose. Requests go to `${JIRA_BASE}`, the skill's name for your site address such as `https://your-domain.atlassian.net`, and the path ends in `webhook/failed`:

```
GET ${JIRA_BASE}/rest/api/3/webhook/failed
```